The `keep` verdict in the audit step of Anthropic's single-agent-loop-kit preserves the full handoff, in which a subagent takes over the conversation. The kit describes it as rare. It applies in two cases only: the subagent must exchange several messages with the user itself, or an outside party controls it. The outside parties that the kit names are another company, a contract and a regulator.